SECURITY.md in the anthropics/anthropic-sdk-rust repository, the security policy of the Anthropic SDK for Rust, names two channels for reporting a vulnerability. The first is email, sent to security@anthropic.com. The second is Anthropic's HackerOne submission form, which the policy links at https://hackerone.com/4f1f16ba-10d3-4d09-9ecc-c721aad90f24/embedded_submissions/new.